Lena, a controller at a furniture maker, asked a model to summarize several quarterly reports and got a bulleted list for one, prose for another, and rounded numbers in a third. Lining them up took her an afternoon.

A prompt that fixes the layout addresses this, and the Claude Cookbook recipe "Using Haiku as a sub-agent" (March 13, 2024) shows one. There, Claude Opus 5.5 wrote the prompt that every Claude Haiku 5.5 extraction call received through the Claude API. Its output rules were:

- Headings that match the prompt's sections.
- Tables with the columns Metric | Current Quarter | Prior-Year Quarter | $ Change | % Change.
- Figures exactly as reported, with units and period labels.
- Page or section references for key figures and explanations where possible.
- A closing 3–5 sentence summary of the main net sales drivers, based only on the document.

Lena can put equivalent rules in her own prompt.